A higher sticker price on a Claude model does not always mean a higher bill. The more expensive model can turn out cheaper on the Claude API if it completes the job in fewer turns. The lower-priced model, when it fails, still charges for the tokens of the failed attempt. The retry is billed on top of that, and the project also bears whatever the failure costs downstream.